Call center supervisors often ask whether agents actually like the answers an AI tool suggests while a customer is on the line. One supervisor, weighing a pilot, went looking for a figure scored by the agents themselves. Anthropic's case study on SK Telecom (SKT), which uses Claude in Amazon Bedrock, reports one. In in-call assistance, the tool that gives agents real-time document search and answers during a call, the quality rating that human agents gave to responses from the large language model (LLM) increased by 34% with Claude. The supervisor should note two things when quoting it. The raters were SKT's human agents, and the number measures their rating of response quality during calls. It is a result reported in Anthropic's case study for SKT's deployment.